`auth` and `resources` are plain PHP arrays in the vault and GitHub repository calls of Claude Managed Agents (beta), and their keys are snake_case: `mcp_server_url`, `refresh_token`, `mount_path`, `authorization_token`. The Anthropic PHP SDK's named method arguments around them are camelCase: `vaultID`, `vaultIDs`, `sessionID`, `displayName`, `authorizationToken`. A single call can therefore contain both styles.

```php
$client->beta->vaults->credentials->update(
    $credential->id,
    vaultID: $vault->id,                  // camelCase argument
    auth: [
        'type' => 'mcp_oauth',
        'access_token' => 'xoxp-new-...', // snake_case key
        'expires_at' => '2026-05-15T00:00:00Z',
        'refresh' => ['refresh_token' => 'xoxe-1-new-...'],
    ],
);
```